**Q: Any ready-made Claude skills I can copy from instead of starting with a blank file?**

Anthropic publishes example skills in its GitHub repository, and they are meant to be used as templates:

https://github.com/anthropics/skills/tree/main/skills

A skill is a directory containing at least a skill.md file, which starts with the required name and description metadata, and it may also include reference files or scripts. When you adapt an example, update the name and description to fit your workflow, because Claude uses the description to decide when to invoke the skill. Make the folder name match the skill's name before zipping it for upload. As with any skill you download, review it before enabling it.